A university's IT manager is willing to let a first trial phase of a student-records rewrite go ahead, but she is not ready to commit to the whole plan. She needs a way to sign for only part of it. The Modernization Brief, the phased plan that the code-modernization plugin's `/code-modernization:modernize-brief` command writes as `MODERNIZATION_BRIEF.md`, ends with section 8, the Approval Block:

```
Approved by: ________________  Date: __________
Approval covers: Phase 1 only | Full plan
```

The first line has blanks for who approved and when. The second offers two scopes. She fills in her name and the date and chooses "Phase 1 only". The narrower scope matches how the command frames the plan: Phase 1 is a pilot, the brief is a hypothesis, and regenerating the brief after the pilot is the normal path.